**Worked example: a music streaming dashboard with the Frontend Design plugin**

A developer who has Anthropic's Frontend Design plugin (`frontend-design`) wants a dashboard for a music product. She types the first example prompt from the plugin's README:

```
"Create a dashboard for a music streaming app"
```

The request is plain language, and it says nothing about fonts, colors or motion. The README describes what happens with such a prompt: "Claude will choose a clear aesthetic direction and implement production code with meticulous attention to detail." By that account the work has two parts, selecting a direction for the design and then writing the code.

When the code arrives, the developer can review it against the four qualities that the README claims for the plugin's production-ready output:

| Quality named in the README | Question for the review |
|---|---|
| Bold aesthetic choices | Does the dashboard commit to a bold look? |
| Distinctive typography and color palettes | Are the type and colors distinctive? |
| High-impact animations and visual details | Do the animations and details have impact? |
| Context-aware implementation | Does the implementation reflect its context? |

The README's other two examples take the same form and could be reviewed in the same way. One is "Build a landing page for an AI security startup", and the other is "Design a settings panel with dark mode".